The clinical-trial-protocol skill in Anthropic's anthropics/life-sciences repository lists five sensitivity analyses for missing data. Complete case uses observed outcomes only, under the MCAR (missing completely at random) assumption. Worst-case sets intervention to worst and control to best, which is conservative. Best-case sets intervention to best and control to worst, which is optimistic. Tipping point analysis identifies the assumptions that would change the conclusions. Pattern-mixture analysis models outcomes by missingness pattern, used if the missingness is potentially informative.